**Worked example: one sentence becomes a website on Rocket**

Rocket.new, from a small Indian software company building on the Claude Platform, turns one natural language prompt into a website or web application with working forms, navigation and design choices already included. Anthropic's case study gives the example of a user who types a single sentence asking for a landing page for an indie electronic artist.

**Before any code is written.** The sentence passes through Rocket's seven-layer decision-making architecture, a series of steps that every prompt goes through. Across these layers the system decides which model to use, whether to enable extended thinking, what design context to feed in, what content decisions to make and how to structure the final code generation.

**Where the work goes.** In the routing the case study described, deep research and strategic decisions about site architecture and user flows went to Claude Opus 4.6. Claude Sonnet 4.5 wrote the code, producing production-ready HTML, CSS and JavaScript. Tasks optimized for speed and cost, where lighter processing was enough, went to Claude Haiku 4.5.

**What comes back.** According to the case study, the user receives a complete site with animations, embedded audio tracks and a visual language that matches the genre. Very few follow-up prompts are needed.

**A larger request.** When the prompt is more complex, Rocket generates a multi-page website with booking flows, forms and navigation. It picks the fonts, color scheme and layout itself, based on context it infers from the prompt.